Partway through a session with a woodworking planner on Claude Opus 4.8, a user asks to see how the cut list was reasoned out. The developer assumes that showing reasoning means restarting the conversation and getting different answers at a different price.

`thinking.display` in the Messages API only sets which text the thinking blocks hold. What Claude generates, what is billed, and the signature stay the same, and the value can change between requests. One request can send this:

```json
"thinking": {"type": "adaptive", "display": "omitted"}
```

The next can send this:

```json
"thinking": {"type": "adaptive", "display": "summarized"}
```

Those two values need no beta header. The other two do: `"updates"` needs `thinking-display-updates-2026-08-18`, and `"titles"` needs `thinking-display-titles-2026-12-01`. `display` with type `"disabled"` or `"between_tools"` returns a 400 error.